**Q: I lead a design team, and one of my designers built a /pattern-audit skill in Claude Cowork. What do we gain if the whole team uses it?**

Everyone gets the same check with the team's context built in. `/pattern-audit` is a custom skill, saved from a pattern consistency audit, that finds existing instances of a design pattern and recommends one to reuse. Once customized, it carries your component inventory, your ownership map and your performance lookups. When your designer shares it with teammates, each of them can call it with one line before crit, changing only the pattern name, and the design system stops growing several ways to do one thing.